**Q: Largest batch of thread events I can ask for in one request? Managed Agents, Claude API.**

The ceiling is 1000. On the beta List Session Thread Events endpoint (`GET /v1/sessions/{session_id}/threads/{thread_id}/events`), the query parameter `limit` is a number in int32 format, and its maximum value is 1000. The parameter is optional, so a request without it is valid. A request at the maximum looks like this:

```
GET /v1/sessions/{session_id}/threads/{thread_id}/events?limit=1000
```

If the thread has more events than one response returns, use pagination: the response carries an opaque cursor in `next_page`, the endpoint accepts a `page` query parameter, and `next_page` is null once no results remain.